**I want to hack on the Code Modernization plugin's live pane. Where's the entry point, and how do I run tests and types?**

Start with `hooks/register.ts`. That module binds the engine at `session.start` and wires the hooks, and everything it calls is a plain function under `hooks/`. Two commands check your work:

```sh
claude plugin test .
tsc -p .
```

The first runs the tests in `tests/`. They cover parsers, layout, estates in eight stacks, and the hooks through the engine's own `$`. The second typechecks them against the declaration file that `/plugin-types` writes into `.claude/types/`. The pane is built on Claude Code's function hooks, an early-access feature that may change between releases.